Picking a conversation back up tomorrow requires a saved history in which every background tool call has been ended. For an async tool loop on the Claude Messages API, the moment to save is right after cleanup, on success and on failure alike. Anthropic's Python tutorial program skips the save: its cleanup sends no request, and the history is discarded on exit. An application adds the step itself after `end_running_calls()`, here with its own `save_conversation` function, to keep `messages`.

```python
try:
    run_loop()
finally:
    end_running_calls()
    save_conversation(messages)  # the application's own function
```